Acceptance of a Model Context Protocol (MCP) Specification Enhancement Proposal (SEP) requires more than half of the Core Maintainers to vote in favor. If more than half vote against, the SEP is marked `rejected` and does not move forward in its current form, though the author can revise it based on the feedback and resubmit it. A proposal that reaches neither threshold goes back to `draft` for revision or later review.